A request sent to the Claude API from the beta Anthropic Rust SDK is allowed 10 minutes by default, and then it times out. A program that needs a different limit, such as 20 seconds for one call, chains a method onto that call before `.await`:

```rust
let message = client.messages().create(params).timeout(Duration::from_secs(20)).await?;
```

When the new limit should cover everything that the client sends, it goes on the builder:

```rust
let client = ClientBuilder::from_env().timeout(Duration::from_mins(1)).build()?;
```

In both positions the method is named `timeout()`.